Invalidation of the Claude prompt cache, meaning cached content has to be written again rather than read, can be triggered by content edits or by settings. Examples on the Claude API include:

- editing the system prompt
- editing a tool definition
- changing `effort`
- changing the thinking configuration
- changing the `speed` setting

Structured outputs add another case: switching the output format partway through invalidates the cache for that conversation. This list gives examples and is not exhaustive.